**Asking a second question of an agent that thinks and uses tools**

Suppose an inventory agent built with the Claude API's Python SDK has answered a question about one product, and the user now asks about another. No code is needed to carry the earlier reasoning forward. The agent's tool loop, which sends requests and returns tool results until Claude answers, already saved every response with its thinking blocks. Continuing is a matter of adding `{"role": "user", "content": question}` to the history that the first question used and starting the loop again. That shared history is the list passed as the `messages` parameter of `client.messages.create`.